Which three sessions were skipped? A developer at an auction house reads **Last checked 6 of 9 sessions** in the console of the self-hosted Managed Agents server that runs its lot-description agents, and the page doesn't say.

Risk detection, which reviews agent sessions and flags high-risk ones, shows only a count on that page. The server log names the sessions, in four kinds of lines. On Docker Compose:

```bash
docker compose logs migrate cma-server | grep -E \
  'call failed|no usable reply|session not reviewed|session left out'
```

Sessions are left out if they're too large or if the check reached a limit. Watch the trend across checks too: if the gap grows, the server might have lost access to the model.